Every few weeks a team lead named Oluchi finds outage records that were fixed long ago and never closed, along with a few that were simply dropped. She wants them surfaced on a regular schedule.

The `ONCALL.md` policy in Anthropic's On-Call Kit includes a "zombie sweep" that runs through two regular reports. The morning sitrep (situation report) lists every open incident with no update in a period the team sets, shown in the template as `{{24h}}`. The weekly handoff lists those quiet for a longer period, shown as `{{72h}}`. Both numbers are placeholders, and a human sets the real values during setup.

The template's sample prompt reads: "record still says active, thread silent since yesterday: close it or update it." The closing or updating falls to Oluchi's team, since Claude never changes an incident's state.